A `pause_turn` stop on a Claude API message thread (beta) is resumed by continuing from the paused response with no messages:

```json
{
  "thread": {"type": "continue", "previous_message_id": "<paused response id>"},
  "messages": []
}
```

The fixed fields, such as `model`, go on this request as usual. A new `user` message is rejected by the API while the turn is paused. If the request enables Resumable Messages (beta), different steps apply after a `max_tokens`, `server_timeout` or `pause_turn` stop.